Juno, an AI health assistant for people with chronic illness, wants to shorten the path to diagnosis. Its approach, described in Anthropic's case study on the company, is to structure a patient's long medical history, lab results and daily conversation into something a doctor can read in a page. The daily conversations take place with Juno's voice and text agents, which run on Claude.